The Zoom connector plays a limited part in grow-pipeline, a skill from Anthropic's Small Business plugin. It brings recorded discovery and sales calls into Step 4, the step that logs activity. Access is read-only and restricted to meetings the owner hosted or attended. Zoom's recordings list covers a one-month window per call, so the skill directs a sweep of recordings to ask month by month instead of requesting a longer range that the list cannot return.